**Q: I assumed any delete ending in `\*` is blocked under Claude Code's PowerShell tool. So would `cmd /c del /q dist\*` in my project be refused as well?**

Not by the `cmd` deletion check. For `rd`, `rmdir`, `del`, and `erase` run through `cmd`, Claude Code counts a trailing wildcard as the folder that it empties, then asks whether that folder is a system path such as a drive root or your home directory:

```powershell
cmd /c del /q C:\*     # judged as C:\, denied
cmd /c del /q dist\*   # judged as dist in your project, not denied
```

The blanket wildcard rule you have in mind belongs to `Remove-Item`, where a bare `*` or a target ending in `/*` or `\*` is denied in every mode. The `cmd` check is on by default and requires Claude Code v2.1.283 or later.